Greptile's Claude Code plugin needs a Greptile API key to be set up before use. After that, the user works with Greptile, an AI code review agent for GitHub and GitLab, through ordinary natural-language prompts. The plugin's marketplace listing suggests four examples: "list my open pull requests", "show me the Greptile review for PR #42", "search for comments about error handling" and "trigger a new code review on my current branch". PR stands for pull request.